`/pdf-viewer:annotate`, the collaborative markup command in Anthropic's PDF Viewer plugin, ends its default workflow with three steps that follow the application of a batch of annotations. In Review, Claude is told to show the screenshot and ask for edits. In Iterate, it is to move to the next section of the document and repeat. In Finish, it is to remind the user that the annotated PDF can be downloaded from the viewer toolbar.